A coworking operator's weekly check warns about Claude plugins with "no rollout policy set." Half the warnings point at tools that employees built for themselves, and the admin finds nothing to fix.

For those plugins the blank is normal. The Plugins API, available to Claude Enterprise organizations, marks ownership in `owner`:

```json
{"type": "organization"}
{"type": "user", "user_id": "user_..."}
```

The second form means the plugin sits in a member's personal marketplace. Member-owned plugins read `null` for both `organization_installation_preference` and `organization_installation_preference_inherited`. Only organization-owned plugins fill them: the first holds the organization-wide setting, and the second says whether that value comes from the marketplace's default.

The check should run on `owner.type` equal to `organization`, or list with the `owner_type` filter set to `organization`. The inherited field then shows which plugins still follow their marketplace's default.